Marcus, a contractor setting up agents for an accounting firm, is building a request in his HTTP client to create a place for the agents' credentials. He has the URL and the JSON body ready but is unsure which version and beta values to type into the header fields.

The Claude API reference examples for Create a Vault (`POST /v1/vaults`), part of the Managed Agents beta, use the same trio of headers on the Claude API, on Claude Platform on AWS and on Google Cloud (Anthropic managed). They declare a JSON body, pin the API version and name the beta:

```
Content-Type: application/json
anthropic-version: 2026-10-21
anthropic-beta: managed-agents-2026-04-01
```

Marcus adds these alongside his authentication, which on the Claude API is `Authorization: Bearer $ANTHROPIC_API_KEY`. The vault he creates will store credentials for agents to use during sessions.